**Finding a server that is missing from the default listings**

A Model Context Protocol (MCP) server that no longer appears in the default API listings of the MCP Registry (a service still in preview) may have been unpublished, meaning its status was changed to `deleted`. That status hides a server and leaves its metadata in place, so the entry remains reachable. The setting that brings such servers back in API results is:

```
include_deleted=true
```